Dana leads a small engineering team that already runs its software delivery on the Harness Platform. Her developers use Claude every day, and she wants to know whether the two can be connected, so that Claude can work with the platform where their apps are built and released.

A connection exists in the Claude marketplace. The plugin is called Harness, and its listing sits at claude.com/marketplace/plugins/harness. The tagline on that listing reads "Build, Ship and Secure your apps on Harness Platform", which names the three kinds of work it is aimed at: building applications, shipping them, and securing them.

To get it, Dana opens the Harness listing in the Claude marketplace and uses the "Add to Claude" link on the page, which opens in a new tab.